`thinking` and `tool_use` blocks from a Claude Messages API response must go back to the API exactly as they came when a conversation involves tool use. They travel inside the `assistant` message that holds the response's `content` array. A related rule covers the rest of the request: once it has been sent, its `system`, `tools` and messages should stay the same for the remainder of the conversation. If they change, returning `thinking` blocks to a model with preserved thinking can produce a 400 error.